Suppose an application still on Claude Haiku 4.5 needs the model to carry out tasks within webpages. That model has no support for the tool meant for such tasks, so using that tool means changing models. Once the Messages API code calls Claude Haiku 5.5, whose model ID on the Claude API is `claude-haiku-5-5`, webpage tasks can go to the browser use tool, `browser_toolset_20260801`.